**Q: Our engineers use Onshape instead of Fusion. If I connect its MCP server, the quoting and design skills in Claude for Manufacturing will use it, yes?**

No. No skill in the plugin uses it, because `design-space-explore` and `rfq-to-quote` are built on Autodesk Fusion. Connecting Onshape enables nothing today, and the `custom-connector` skill's known-systems reference tells Claude to say so. The server, an Onshape Labs app at `https://fs-mcp.labs.onshape.app/mcp`, can still be added through `custom-connector`. You opt in to Onshape Labs, open the Onshape App Store, find FeatureScript MCP Server and click Subscribe. Sign-in is automatic, with nothing to generate. Whether the subscription costs anything is not stated publicly, so the reference marks it unconfirmed.